**I'm new to Claude Code plugins and want an agent that writes tests. I assumed the plugin-dev template only fires when somebody actually asks for tests. Is that so?**

No, it covers a second case as well. The test generation agent template in the plugin-dev agent triggering guide is meant for generating tests for code that lacks them, and it has two scenarios. One is the direct ask, where the user wants tests for a particular function, module or feature and the agent produces a comprehensive suite. The other is proactive: the assistant has just written untested code and generates tests before calling the task done.

```markdown
## When to invoke

- **Explicit test request.** The user asks for tests covering a specific function, module, or feature. Generate a comprehensive test suite.
- **Proactive coverage after new code.** The assistant has just written new code with no accompanying tests. Generate tests before declaring the task done.
```